Nadia maintains five small shutdown scripts for Claude Code, each needing two or three seconds. They keep getting cut short, and she doesn't want to edit five configuration entries.

One environment variable handles it. Her scripts are `SessionEnd` hooks, which run when a session ends and default to a 1.5-second timeout. `CLAUDE_CODE_SESSIONEND_HOOKS_TIMEOUT_MS` explicitly overrides the overall time budget for these hooks, and its value also becomes the timeout for every hook that has no `timeout` of its own. The unit is milliseconds, so this launch sets the budget to 5 seconds:

```bash
CLAUDE_CODE_SESSIONEND_HOOKS_TIMEOUT_MS=5000 claude
```

The per-hook effect needs Claude Code v2.1.268 or later. Before that version the variable raised only the overall budget, and a hook lacking its own `timeout` was still canceled after 1.5 seconds.